**The Digest Skill in Anthropic's Enterprise Search Plugin**

Enterprise Search is a plugin in Anthropic's GitHub repository `anthropics/knowledge-work-plugins`. It is designed primarily for Cowork, Anthropic's agentic desktop application, and also works in Claude Code. One of its skills, `digest`, is a set of written instructions in `enterprise-search/skills/digest/SKILL.md`. The skill has Claude scan recent activity across every connected source and produce a structured daily or weekly digest that highlights what matters.

The skill's description names three occasions for it: catching up after time away, starting the day with a summary of mentions and action items, and reviewing a week's decisions and document updates grouped by project.

Before gathering anything, Claude is told to identify which MCP sources are connected, meaning the tools that the user has added in their MCP settings. This check follows the same approach as the plugin's search command. Six categories are covered, each written as a placeholder rather than a product name: `~~chat`, `~~email`, `~~cloud storage`, `~~project tracker`, `~~CRM` and `~~knowledge base`. The plugin's CONNECTORS.md file is the place to look up unfamiliar placeholders or see which tools are connected.

Gathered activity is then sorted into four categories: Action Items, Decisions, Mentions and Updates. Action items cover direct requests made to the user ("Can you...", "Please...", "@user"), tasks that are assigned or due soon, questions awaiting the user's response, and review requests.

The finished digest is arranged by topic, project or theme rather than by source. A chat thread, an email and a document edit that concern the same project are merged under one project heading instead of appearing in three separate lists.